An escape-room design tool drafts puzzles about safes and alarm systems. Its developer wants Claude Opus 4.8 to take over whenever Claude Fable 5.2 declines, but the existing Python code uses plain `client.messages.create`.

Server-side refusal fallbacks are a beta of the Claude API, so the call moves to the SDK's beta namespace. It gains a beta flag and a list of model objects:

```python
response = client.beta.messages.create(
    model="claude-fable-5-2",
    max_tokens=16000,
    betas=["server-side-fallback-2026-07-01"],
    fallbacks=[{"model": "claude-opus-4-8"}],
    messages=[{"role": "user", "content": "Design a vault puzzle for six players"}],
)
```

This list form also accepts `server-side-fallback-2026-06-01`, while the scalar form `fallbacks: "default"` needs `-2026-07-01`. Any other `server-side-fallback-*` value returns a 400. The Batches API rejects the parameter. Amazon Bedrock, Vertex AI and Microsoft Foundry lack it, and it isn't listed for Claude Platform on AWS, so clients there register `BetaRefusalFallbackMiddleware`.